A custom hillclimb results page is an HTML page built in addition to the standard `report.html` when an eval for a Claude-based app is improved round by round, each round trying a new variant. Its layout puts variants first and cases second. Every variant has its own row holding a one-line description of the change, the held-out score with its interval, the train score, and the guardrail and cost columns carried over from the hillclimb status table. The best variant is marked.